**I added a custom `Cookie` header to my server in the MCP Inspector, but the token exchange doesn't carry it, even though it's the same origin. Bug?**

That is intended. The MCP Inspector does copy a server's custom `headers` onto the OAuth requests it makes to that server's own origin, including discovery, client registration, the code exchange, refresh and revocation. Two limits apply to the copying:

- `Authorization`, `Cookie` and the framing and content-negotiation headers are never copied.
- A header that the OAuth request already sets is never replaced by your custom value.

A routing header such as `X-Environment: staging` does get carried over, as long as the request doesn't already set it. No custom header is sent to an authorization server on another origin.